The treasurer of a community radio station asks a volunteer developer what it will cost to let Claude open and tidy the show-notes files behind the station's podcast feed. The developer isn't sure whether file editing is billed under a scheme of its own.

Claude Platform's text editor tool, which lets Claude view and modify text files through the Messages API, shares its pricing structure with the other tools used with Claude. Input and output tokens are charged at the standard rates of whichever Claude model handles the request, and the tool contributes a fixed number of additional input tokens.

For `text_editor_20250728`, that fixed number is 974 tokens on Claude 4.7 and later models and Claude Mythos Preview, and 745 tokens on Claude 4.6 and earlier models. The station's estimate is therefore the base input tokens plus that overhead at the model's input rate, plus output tokens at its output rate.